A developer reading a Claude Managed Agents session event stream with default settings sees no response text until a model request finishes. At that point the text arrives in a buffered `agent.message` event. An interface that should display the answer piece by piece, as the model generates it, needs a live preview in addition to that buffered event. The Managed Agents feature that supplies this preview is called event deltas, and it is in beta.